**Q: `/policy-drafting` in claude-for-legal: what does it read first, and what are the steps?**

The `policy-drafting` skill of the employment-legal plugin tells Claude to start by loading the plugin's configuration file:

```
~/.claude/plugins/config/claude-for-legal/employment-legal/CLAUDE.md
```

That file supplies the jurisdictional footprint (the states and countries where the company has employees) along with the handbook's location and format. Five steps follow:

1. Scope the policy.
2. Run a jurisdictional scan across the footprint.
3. Draft the core policy.
4. Write state supplements.
5. Cross-check the draft.

The result is a core policy plus supplements for the states whose rules differ.